An administrator looking for a managed setting to allow beta features in Claude Desktop may come across a key with exactly that description, but it carries a deprecation. It was marked deprecated on 2026-06-18 in v1.14271.0, the very release that introduced it. The key with this added-and-deprecated-at-once history is `betaFeaturesEnabled`.